A developer building a cooking assistant in Python has two complaints. His tools sit idle until Claude's streamed reply has finished, and he has been investigating cache behavior with homemade logging.

Both point to version 1.9.0 (2026-09-28) of the Anthropic Python SDK. That release added the option to run tool calls while the reply streams. The behavior is optional, so it is his choice whether to use it.

Version 1.9.0 also made cache diagnostics generally available (GA). The feature appears as `diagnostics` in two places: on `MessageCreateParams`, the parameters for creating a message, and on `Message`, the object that comes back.

The release added a thinking type named `between_tools` as well. If his code branches on a fixed list of thinking types, that list needs the new value.